A recipe chatbot written in TypeScript streams replies from Claude Haiku 5.5. A backup model is configured for refusals, but a refused reply ends in the stream without the backup ever answering.

The backup mechanism is client-side fallback, a beta SDK middleware for the Messages API that retries refused requests on models you list. Refusals from Claude Haiku 5.5 carry no credit token, and that limits retries during streaming:

- The TypeScript, C#, Java, and Ruby SDKs never retry these refusals in a stream.
- The Python, Go, and PHP SDKs retry them in a stream only before any output.

The chatbot's behavior is therefore expected. The developer should check the stop reason on the final message of each stream and handle a refusal there. A team streaming Claude Haiku 5.5 from Python, Go, or PHP needs the same check for refusals that arrive after output has started.